**When Kai fixes a vulnerability automatically, doesn't it risk breaking the application?**

Kai, a cybersecurity company whose AI-native platform uses Claude as its analysis layer, designs its fixes to avoid that. For findings it has validated as real exposures, Kai generates least-invasive auto-remediation. Part of generating that fix is resolving dependencies in both directions, upstream and downstream, so that the fix would not introduce a breaking change. The auto-remediation applies to validated findings only; the platform first uses multiple investigative agents to separate true exposures from noise. Anthropic's customer case study on Kai calls remediation the point where Kai's ability to preempt attacks becomes concrete for engineers.